Wen, a platform engineer, fixed a bug in the Anthropic TypeScript SDK so that a malformed option now throws where it used to be accepted. Most of her diff is test code, so she filed the release note as test work, and CI failed the pull request.

The `CLAUDE.md` in anthropics/anthropic-sdk-typescript lists the types a changelog entry may have: `feat`, `fix`, `perf`, `revert`, `chore`, `docs`, `style`, `refactor` and `build`. The types `test` and `ci` are hidden commit types, so CI fails a PR whose entry uses one, with or without a `!`.

Her change also must not be hidden. A change users will notice gets a changelog note even when it fixes a bug. The guide names rejecting input that used to be accepted as one such change, and a different error type as another. Wen retypes the entry as `fix`.